# Design note: what a passing pre-check does not guarantee in the Plugins API

This note covers a release pipeline for a Claude Enterprise organization, the only kind of organization that has the Plugins API. The pipeline validates a plugin marketplace before synchronization and also uploads some plugins directly.

**A clean validation report is not proof of delivery.** Marketplace validation performs only the content checks that a synchronization begins with. It never runs the content scan, the check of plugin files that an organization can have switched on. A plugin missing from `plugin_errors` may therefore still fail or be skipped at synchronization. Files that the scan cannot check are one case: validation raises no error for them.

**Unscannable files have two outcomes when content scanning is on.**

- For a plugin that already exists, the update is skipped if the synchronization finds the problem, and the served version (the one members receive) stays as it was.
- For a plugin new to the marketplace, the plugin is stored, but its scan finishes as `errored`, which withholds it from members.

**One warning gives a partial signal.** The pipeline surfaces `marketplace_sync_plugin_not_scannable`, validation's estimate that the files are too repetitive to scan. It can't be relied on in either direction: reports include it even where scanning is off, and a scan may end `errored` with no such warning beforehand.

**Local checks on uploads are incomplete as well.** When creating a plugin or a version breaks an upload requirement, the server answers `400` and stores nothing, unless that rule says otherwise. The response has no `error_code`, so the pipeline shows `message` to the author, and that text might omit some problems. Because the server applies further checks, an upload that meets every published rule can still be refused, and the pipeline handles refusal as a possible result.